The founder of a wedding-speech drafting app, which runs on Claude, wants better scores by Friday. Her test script executes without errors, so she plans to start rewriting prompts tonight and check the scoring logic later.

The `/claude-api hillclimb` flow reverses that order. Hill-climbing means running a fixed eval, reading the failures, changing the app and running again. Before any round is spent, the flow requires proof that the eval can be trusted, which is a higher bar than running cleanly. A loop driven by a broken measurement is worse than no loop at all: it "improves" an artifact of the harness, declares victory and ships nothing real.

For the speech app, the proof includes recomputing the headline score from per-case results and reading several of the lowest-scoring baseline cases to see whether the grading was fair.